**My worker sometimes emits trailing log lines after I've reported the job as done. I figured an async call on the Claude API stays open, so I can forward those under the same `tool_use_id`. Right?**

It stays open only until the final result. With async tools, a call accepts more results while its status is `running`. Once you send the final result, such as a `tool_result` with `"status": "completed"`, `"status": "failed"`, or no `status` at all, the call has ended and you send nothing more for it.

Drop any output that arrives after that point. Those trailing log lines should be discarded by your application instead of being added to a later `user` message as another result of the call.